`CLAUDE_CODE_MAX_CONTEXT_TOKENS` is an environment variable for Claude Desktop deployments that send requests through an LLM gateway. An administrator sets it to declare a context window other than 1M tokens for a model ID that a session doesn't recognize, such as a routing alias. Without a declaration, the session assumes 200K tokens for such an ID and compacts near that size, which means it summarizes the conversation and continues from the summary. The variable goes in Claude Code managed settings, where new settings can replace Claude Desktop's policy, including the sandbox.